**How can I check which IP ranges our organization has allowlisted, and whether that list is actually switched on?**

One call answers both questions. Get IP Allowlist, a beta endpoint of the Claude API, retrieves the organization's IP allowlist and whether it is enforced:

```
GET /v1/organizations/ip_allowlist
```

The enforcement state is worth reading alongside the list because writing a new list does not change it. Replace IP Allowlist, which is a `POST` to the same path, swaps in a new list without turning enforcement on or off. Get IP Allowlist is the call that shows you both the current list and whether it is enforced.